**Q: Class or instance? I have a Pydantic model for Claude's answer and can't tell which one the Python SDK wants, or which method takes it.**

Pass the class itself, without instantiating it. In the Claude Python SDK, a structured outputs request (one whose response follows a schema you supply) goes through `client.messages.parse()`. The Pydantic class is the value of `output_format`, next to `model`, `max_tokens` and `messages`:

```python
from pydantic import BaseModel

client = Anthropic()


class Classification(BaseModel):
    category: str
    sentiment: str


response = client.messages.parse(
    model="claude-opus-5-6",
    max_tokens=1024,
    output_format=Classification,
    messages=[{"role": "user", "content": "Classify this feedback: Setup was easy."}],
)

print(response.parsed_output)
```

Notice that `output_format=Classification` has no parentheses after the name. The result is read from `response.parsed_output`.